Lucía wrote a Ruby tool that lets an AI assistant look up public river levels. It never changes anything, so she declared nothing about its behavior and assumed it would be presented as harmless.

That assumption is wrong with the Ruby SDK for the Model Context Protocol (MCP), the `mcp` gem. Tool annotations are hints to the host application about how a tool behaves, and there are four: `read_only_hint`, `destructive_hint`, `idempotent_hint` and `open_world_hint`. The gem sends all four, and its defaults (destructive, not idempotent) suit a tool that writes. A read-only tool should therefore set every hint explicitly inside its `MCP::Tool` subclass:

```ruby
annotations(
  read_only_hint: true,
  destructive_hint: false,
  idempotent_hint: true,
  open_world_hint: true
)
```

These values describe a tool that only reads from an outside service. They remain hints, not guarantees, which hosts should rely on only for trusted servers.